**Evaluating script in a page and getting a value back to Claude**

When Claude runs script inside a webpage through the browser use tool, the result comes from whatever the final expression evaluates to, delivered as text. No `return` statement is involved, so an application implementing this call should evaluate the input as an expression within the page's own context and send back that last value. The member that works this way is `javascript_exec`, one of four members of `browser_toolset_20260801` on the Claude API that are off unless enabled in `configs`.